No access yet to the Enterprise Frontier Safeguards beta on Claude Platform on AWS? Check the program's card in the Verification Portal. An application still has to be made when the card reads **Apply**. One already exists when it reads **View**, and the application's page then either offers a way to the terms or leaves you waiting for the decision. The button that leads to the terms is **Finish setup**. Anthropic support or your account team handles the remaining cases, including a portal that you can't open.